Hoping to cut costs, the author of a board-game rules helper stopped editing the opening prompt whenever players enabled an expansion, and now adds the new instructions later in the chat. Input costs on Claude Opus 4.8 have not moved.

Appending a `role: "system"` message partway through `messages`, a mid-conversation system message on the Messages API, protects an existing prompt cache because the start of the prompt stays unchanged. It does not create a cache entry by itself. Caching happens only when the request carries `cache_control`, through the top-level automatic caching field or an explicit breakpoint on a content block. This helper sends neither, so there were never any savings to keep. Turn on the top-level field, or mark the last unchanging block, for example the rulebook text:

```json
{ "type": "text", "text": "Rulebook: ...", "cache_control": { "type": "ephemeral" } }
```